**Q: Our pilot of Claude Desktop on Microsoft Foundry used one shared key. For the company-wide rollout I want each person to log in with their own work account. Which option does that?**

In-app Entra ID sign-in. It is the approach for a broad rollout of Claude Desktop on 3P (third-party) with Microsoft Foundry that needs per-user identity, which a shared API key does not provide. Three configuration keys control it: `inferenceFoundryTenantId`, `inferenceFoundryClientId` and `inferenceFoundryAuthFlow`.

Users sign in with their Microsoft Entra ID account inside the app by one of three flows: a device code (the default), the system browser, or the OS identity broker, which is the operating system's native Microsoft account picker. This approach also requires an application registration in Entra ID.